**Fixing a missing thinking block in a tool loop**

*Our agent uses extended thinking with `budget_tokens` on the Claude API. To keep the history tidy, we save only the tool call from each assistant message and send that back with the tool result. The requests succeed, but the responses have no thinking block. How do we get it back?*

Stop trimming the assistant message. Send the assistant turn back whole, and make sure its thinking block comes first.

Your cleanup step is the cause. If the turn in progress doesn't open with a thinking block, the Claude API handles the request with thinking off and raises no error, which matches what you're seeing. A request that ends with a prefill has the same result, so rule that out too.